**Q: So when Graphite's reviewer flags something, it also offers a fix I can apply in one click? That's how a coworker described it.**

Your coworker has it right. Anthropic's case study on Graphite, the developer platform, says that when the Claude-powered reviewer identifies an issue, the system automatically generates a fix suggestion. A developer can implement that suggestion with a single click. This shortens the traditional fix-and-review cycle, in which a developer waits for feedback, makes fixes and then goes through a re-review. The case study reported that 67% of the AI's suggestions led to code changes.